**How to create a custom skill and attach it to a Managed Agents agent (Python)**

A custom skill is a skill that you upload through the Claude Platform Skills API. It differs from an Anthropic skill, which an agent references by a name such as `"xlsx"` or `"pdf"`.

1. **Create the skill.** Send `POST /v1/skills`. Custom skills are identified by a Skills API ID, such as `"skill_abc123"`.

2. **Attach it to the agent.** In Managed Agents, skills are attached to the agent definition through `agents.create()`, which the Python SDK exposes under `client.beta`. Pass the Skills API ID as `skill_id` and set `type` to `"custom"`:

```python
agent = client.beta.agents.create(
    name="Financial Agent",
    model="claude-opus-5-6",
    system="You are a financial analysis agent.",
    skills=[
        {"type": "custom", "skill_id": "skill_abc123", "version": "latest"},
    ]
)
```

The `version` field takes `"latest"` or a specific version number. It is optional and defaults to `"latest"`.

3. **Look the skill up when needed.** The same ID fills the `{id}` slot in Skills API paths, so `GET /v1/skills/skill_abc123` retrieves this one skill.

4. **Add a version when the skill changes.** Send `POST /v1/skills/{id}/versions`, which here is `POST /v1/skills/skill_abc123/versions`. This call creates a new version of the existing skill. The call in step 1 creates a skill, so it is the wrong one for this step.